**Q: Does the claude-for-legal international-expansion skill include a lookup table of employment law by country?**

No. The international-expansion skill in Anthropic's employment-legal plugin contains no country-specific employment law. Its stated reason is that the substantive rules change frequently and vary by role, headcount and industry. Instead of relying on a stored reference table, the skill routes every country through an outside-counsel briefing. For whichever country a company is hiring in, the skill's output is a briefing request that walks outside counsel through the country-specific issues.